A Compliance Access Key is the credential behind session retrieval in Anthropic's Compliance API. Listing the sessions that users run in Claude apps and agents, such as Cowork and Claude Code, requires this key type, and so does fetching their transcripts. An organization that already has a Compliance Access Key can use that existing key, provided it carries the relevant scope. The key goes in the `x-api-key` header, and the session endpoints serve Claude Enterprise data only.